An exported `ANTHROPIC_AUTH_TOKEN` or `ANTHROPIC_API_KEY` silently overrides a profile when the Anthropic Terraform provider looks for a Claude API credential. No warning appears in the provider's output. The one exception is a provider block that sets the `profile` argument. Without that argument, a job or shell that means to authenticate with a profile must have both variables removed from its environment.